**Three nested documents in ASM**

The Allotrope Simple Model (ASM) uses nested documents for semantic grouping, as described in the field classification guide of the instrument-data-to-allotrope skill (Bio-Research plugin). The `sample document` covers what was measured and contains the sample ID, locations and plate identifiers. The `device control aggregate document` covers how the instrument operated and contains settings, parameters and techniques. The `custom information document` is for vendor-specific fields, meaning non-standard fields that don't map to ASM.